**Example layout for an Agent Skill covering several BigQuery datasets?**

Organize it by domain. `SKILL.md`, the Skill's main file, handles overview and navigation, and a `reference/` directory holds one file for each domain:

```
bigquery-skill/
  SKILL.md
  reference/
    finance.md
    sales.md
    product.md
    marketing.md
```

Inside `SKILL.md`, give every dataset a single line that names what it covers and links to its file:

```markdown
# BigQuery Data Analysis

## Available datasets

**Finance**: Revenue, ARR, billing → See [reference/finance.md](reference/finance.md)
**Sales**: Opportunities, pipeline, accounts → See [reference/sales.md](reference/sales.md)
**Product**: API usage, features, adoption → See [reference/product.md](reference/product.md)
**Marketing**: Campaigns, attribution, email → See [reference/marketing.md](reference/marketing.md)
```

With this layout, a question about the sales pipeline leads Claude to `reference/sales.md` without requiring it to read the finance or marketing files.